An MCP App in Claude that calls an outside API or loads an outside script is blocked unless the origin has been declared, because the content security policy starts with all external origins shut off. To open one up, the developer edits the content item returned by the `resources/read` handler for the `ui://` resource concerned. That item carries the resource's `_meta.ui` object, and the needed origins go in its `csp` field, written in full as `_meta.ui.csp`.